**The second client's log shows a capacity message**

Switching a Claude Enterprise MCP tunnel to a new connect token on Docker Compose briefly runs two tunnel clients, so the tunnel must be below its tunnel client limit. If the extra client's logs contain `at capacity`, don't retry straight away. Remove the extra client, and write the old token back to `data/connect-token` if a fix can't happen immediately. Before another attempt at the switch, correct the cause by following the guidance titled "The tunnel is at capacity".